Before counting on access to an early Claude feature, confirm that your plan supports it by reading that feature's own article in the Claude Help Center. Those articles are linked from the Help Center's table of current pre-release features. The check matters because plan availability differs among the features that Anthropic labels beta or research preview.